**Checklist: moving a workload from Claude Sonnet 5.6 or Claude Opus 5.6 to Claude Mythos 5.1**

This list assumes that your organization is already verified through one of Anthropic's verification programs, which Claude Mythos 5.1 requires.

- [ ] **Use the ID for your platform.** On Amazon Bedrock it is `anthropic.claude-mythos-5-1`, and on Amazon Bedrock (bedrock-runtime) it is `global.anthropic.claude-mythos-5-1`. The Claude API, Microsoft Foundry and both forms of Claude Models on Google Cloud (Google managed and Anthropic managed) use the plain `claude-mythos-5-1`.
- [ ] **Review effort.** The effort parameter steers adaptive thinking, in which the model decides how much to think. Its Claude API default is `medium` on Claude Sonnet 5.6 and Claude Opus 5.6, but `high` on Claude Mythos 5.1. Adaptive thinking is always on for all three.
- [ ] **Keep your size limits.** Each of the three has a 1M-token context and 128K max output.
- [ ] **Raise the budget.** Input / output per million tokens goes from $2 / $10 (Claude Sonnet 5.6) or $4 / $20 (Claude Opus 5.6) to $10 / $50.
- [ ] **Change the cache read rate.** Prompt cache reads cost 5% of base input on Claude Opus 5.6, Opus 5.5, Sonnet 5.6 and Sonnet 5.5. On Claude Mythos 5.1, as on Claude Mythos 5.2, Fable 5.2 and Fable 5.1, they cost 2.5%. Other models are charged 10%.
- [ ] **Account for an earlier knowledge cutoff.** Claude Sonnet 5.6 and Claude Opus 5.6 reach October 2026, while Claude Mythos 5.1 reaches June 2026.